**A user's question and a finished background call in the same turn**

A user types a follow-up just as a slow async tool call completes, and both need to reach Claude in one request. On a conversation stored through the beta `thread` field of the Claude Messages API, order them with the tool output at the very front: first message of the continue request, ahead of the user's words or any other text there. Output that arrives this way is called a late result.